`mcp-proxy` is the proxy image of Helm chart 2, the research preview chart for MCP tunnels in Claude Enterprise. That image name belongs to the earlier version. In the current MCP tunnel release the proxy image is called `tunnel-gateway`, and Anthropic's release workflow signs it along with the Helm chart and the `tunnel-client` image. Both `mcp-proxy` and `tunnel-gateway` therefore name a proxy image, each for a different version of MCP tunnels.